**The user-activation requirement for `ui/open-link`**

The user-activation requirement means that Claude bypasses its **Open external link** modal only when an MCP App's `ui/open-link` request follows a real user gesture, such as a button click. Requests sent programmatically, on a timer, or after the browser's activation window has expired don't get the bypass, even for destinations that a directory connector has allowlisted. The modal's confirmation click supplies the gesture that the browser requires to open a new tab.